Giving up 4.2 percentage points of passed attempts bought a 32% lower cost in Anthropic's October 2026 coding benchmark on Claude Managed Agents, and giving up 3.3 points bought 30%. Both trades are relative to Claude Opus 5.5 working alone at `medium` effort, and both come from letting it delegate to Claude Haiku 5.5 subagents. The first used a delegation prompt as the orchestrator's system prompt; the second added no prompt. The 32% shrinks to 27% (interval 25% to 30%) once the evaluation's extra safety check on tool calls is included in the cost.